**The $50 USD ceiling on caps before an app goes live**

$50 USD is the highest spend cap that a customer can have for a Claude Platform linked billing (beta) OAuth app that isn't live. Raising the cap is one of the normal remedies for a spending refusal, but it stops at that amount. Once Claude API requests billed to the customer are refused at $50 USD, the refusal continues until the start of the next month in UTC. You see it as HTTP `402` with the code `linked_organization_spend_limit_reached`.